**Questions and answers: what passes a model-judged RAG evaluation?**

In the end-to-end evaluation recorded in the Claude Cookbook guide "Retrieval augmented generation" (July 2, 2024), Claude 3.5 Sonnet judged answers written by Claude 3 Haiku against reference answers. A Generated Answer was marked correct if it kept the reference's core substance, with no contradiction and no critical gap.

**Did the wording have to match?**
No. One reference said that an `overloaded_error` event in a Claude API stream "would normally correspond to" HTTP status code 529 in a non-streaming context. The Generated Answer phrased this less formally and passed, because the 529 code was identical.

**Could a concept be described another way?**
Yes. A reference written for Claude 3-era models held that a response could be guided by pre-filling, and that `max_tokens` could produce short responses by limiting output length. The Generated Answer described pre-filling as putting text in the `content` field of the `assistant` message, and Claude 3.5 Sonnet accepted it.

**Did extra detail hurt?**
Not when it agreed with the reference. On prompt chaining, which divides a complex task into smaller subtasks, the references said that each subtask receives Claude's full attention, so accuracy rises and errors and inconsistencies fall relative to doing everything at once. Answers that added points on clarity, traceability and debugging still passed.

**What had to survive in a technical comparison?**
The key distinction. The reference on streaming formats stated that Messages API streaming responses can include multiple content blocks of varying types, making them more complex than Text Completions streaming. The Generated Answer kept that point, added implementation details, and was marked correct.